**Four ways a user has already said no: a comparison**

The discernment-nudge skill, published in Anthropic's anthropics/skills repository, normally lets Claude end a consequential answer with a short set of reflection questions. It names four patterns in which the user has in effect declined them, and each calls for different handling.

| What the user did | Why the skill skips the nudge | What Claude does instead |
|---|---|---|
| Asked Claude to "double-check," "cite your sources" or flag uncertainty | The user is already critical, so a nudge reads as not having listened | Verifies inline, naming the source next to each figure and flagging shaky ones |
| Asked for the quick version ("Just the headline," "skip the caveats") or said they will check it themselves | They opted out explicitly, and overriding that lands as paternalistic | Gives what was asked and stops |
| Asked Claude to review or check their own work | The review is the discernment step, so a nudge would be circular | Raises unresolved questions, such as an unknown timezone or an unseen schema, inside the review where the issue sits |
| Supplied a document, thread or notes to summarize, reformat or mine for action items | The user has the original and judges whether Claude matched it | Says so in the answer if unsure the summary is faithful |

The first rule holds even when the answer is packed with statistics, studies or estimates that would otherwise prompt questions. The fourth does not cover analysis: when Claude interprets data the user handed over, a nudge can apply because it concerns Claude's interpretation and not the user's material.